Is a Cloud KMS key mandatory, and does storage begin as soon as a bucket is configured? For Enterprise Frontier Safeguards (EFS, in beta) on Google Cloud's Agent Platform, both answers are no. Keys are an optional setting, and EFS begins using a Cloud Storage bucket only after the Google Cloud project has been opted in by following the setup guide from the Anthropic account team. Buckets and any keys are set through the beta data controls API on the Claude API.